Organization settings > Data and privacy is where the Primary Owner of a Claude Team or Enterprise organization exports data. An export started there covers the whole organization. It takes the place of the personal route for this role, since Primary Owners don't see the "Export data" button in their personal settings at all.